A dance teacher gives remote classes through her studio's web app. She wants her own picture flipped like a studio mirror and a way to change how the class is displayed. Her developer, Luis, also needs to know what each device supports before he offers a custom arrangement.

The app is built on the Zoom Video SDK UI Toolkit, Zoom's prebuilt video interface library, which has three control methods. As listed in the ui-toolkit skill of the partner-built Zoom plugin in Anthropic's knowledge-work-plugins repository, `mirrorVideo()` mirrors the self video, `changeViewType()` switches the view mode, and `isSupportCustomLayout()` checks device support.

Luis can call `mirrorVideo()` for the flipped picture, `changeViewType()` for the display change, and `isSupportCustomLayout()` for the device check. A related listener, `onViewTypeChange()`, reports when the view mode has changed.